To greet Claude Opus 5.6 from a Python script over the global endpoint of Claude Models on Google Cloud (Google managed), a developer supplies a Google Cloud project ID and the region `"global"`. Authentication comes from Application Default Credentials. The project must have zero data retention approved for Claude Opus 5.6 or data sharing turned on, or the call fails with a 403 error. The Anthropic SDK class that accepts these settings is `AnthropicVertex`:

```python
from anthropic import AnthropicVertex

project_id = "MY_PROJECT_ID"
region = "global"

client = AnthropicVertex(project_id=project_id, region=region)

message = client.messages.create(
    model="claude-opus-5-6",
    max_tokens=1024,
    messages=[
        {
            "role": "user",
            "content": "Hey Claude!",
        }
    ],
)
print(message)
```